CloudWatch dashboards are something the infrastructure README of riv2025-long-horizon-coding-agent-demo suggests creating as custom additions to the Claude Code Agent deployment. The repository is Anthropic's archived demo from AWS re:Invent 2025. Four kinds of content are proposed for the dashboards:

- CPU and memory utilization of ECS, which runs the container
- Throughput and IOPS of EFS, the persistent file system
- Custom metrics, namely `SessionSuccess` and `SessionDuration`
- Log insights queries